A release manager at a payroll software firm reviews nightly runs of a coding agent built on the Claude TypeScript Agent SDK. Each morning he wonders whether the agent's side checkout still exists and whether any work was thrown away when the agent left it.

That side checkout is a git worktree, and the `ExitWorktree` tool reports the action taken and details of the worktree that was exited:

```typescript
type ExitWorktreeOutput = {
  action: "keep" | "remove";
  originalCwd: string;
  worktreePath: string;
  worktreeBranch?: string;
  tmuxSessionName?: string;
  discardedFiles?: number;
  discardedCommits?: number;
  message: string;
};
```

His nightly summary can print `action`, which is either `"keep"` or `"remove"`, beside `worktreePath`, `originalCwd` and `message`. Those four fields are required. The numbers `discardedFiles` and `discardedCommits` are optional, as are the strings `worktreeBranch` and `tmuxSessionName`, so the summary should show them only when present.